# Code review: a two-filing SubQuestionQueryEngine in Python

The code under review follows the Claude Cookbook recipe "SubQuestionQueryEngine" (published March 1, 2024), which uses LlamaIndex with Claude Opus 5.5 to answer questions across the Uber and Lyft 2021 10-K filings. Only the Lyft half is shown.

```python
from llama_index.core import SimpleDirectoryReader, VectorStoreIndex
from llama_index.core.query_engine import SubQuestionQueryEngine
from llama_index.core.tools import QueryEngineTool, ToolMetadata

lyft_docs = SimpleDirectoryReader(input_files=["lyft_2021.pdf"]).load_data()
lyft_index = VectorStoreIndex.from_documents(lyft_docs[:100])
lyft_engine = lyft_index.as_query_engine(similarity_top_k=5)

query_engine_tools = [
    QueryEngineTool(
        query_engine=lyft_engine,
        metadata=ToolMetadata(
            name="lyft_10k", description="Provides information about Lyft financials for year 2021"
        ),
    ),
    # matching uber_10k tool goes here
]
sub_question_query_engine = SubQuestionQueryEngine.from_defaults(
    query_engine_tools=query_engine_tools
)
```

**Loading.** One PDF per `SimpleDirectoryReader` call matches the recipe and keeps the two filings apart, so each can have its own index.

**The slice.** `lyft_docs[:100]` indexes 100 of the 238 pages that Lyft's filing loads as. The same slice on Uber's filing covers 100 of 307. The recipe does this too, but the remaining pages are not in the index.

**No model arguments.** This is consistent with the recipe, provided an earlier cell configured LlamaIndex's `Settings`. Please confirm that these lines run first, with `llm` and `embed_model` already created:

```python
from llama_index.core import Settings
Settings.llm = llm
Settings.embed_model = embed_model
Settings.chunk_size = 512
```

**Tools.** Wrapping the engine in `QueryEngineTool` with a `ToolMetadata` name and description is how the sub-question engine gets a source. Add the `uber_10k` entry before merging.

**Construction.** The import from `llama_index.core.query_engine` and the `from_defaults(query_engine_tools=...)` call are both correct.